On his laptop, Tomasz has Claude Code read tickets from the team's issue tracker without trouble. He is a build engineer, so he puts the same task into the nightly pipeline, where it no longer behaves as it did at his desk.

The pipeline runs Claude Code non-interactively:

```bash
claude -p "summarize the open tickets"
```

The `-p` mode runs once and prints a result, and it differs from an interactive session in two ways. First, MCP servers, which connect Claude Code to external tools such as an issue tracker, cannot prompt for sign-in there if they need OAuth. Second, approvals that Tomasz granted interactively do not carry over.

For non-interactive and CI runs, the preferred setup is API-key authentication with `ANTHROPIC_API_KEY`, together with MCP servers configured with tokens held in environment variables.